A beekeeping supply store pointed its order assistant's proxy at a tool server by hostname. The name resolves, yet the proxy refuses to dial it and logs:

```
IP validation failed: <ip> is not a private address
```

With MCP tunnels on Claude Platform (research preview), this line means the upstream MCP server resolved outside the RFC1918 private ranges: `10.0.0.0/8`, `172.16.0.0/12` and `192.168.0.0/16`. By default the proxy dials only those ranges, as SSRF protection, and only over IPv4.

If the logged address is legitimate, add the narrowest CIDR that covers it to `upstream.allowed_ips`. Setting that key replaces the RFC1918 default, so the list must also contain the private ranges that other upstream servers use. Avoid `0.0.0.0/0` outside local testing, since it turns SSRF protection off entirely.